Developers calling the Claude API from Java have had a stable official client since March 31, 2025, and Go developers have had one since May 22, 2025. These clients are Anthropic's Java SDK and Go SDK. Each began as an alpha on December 17, 2024, and the Java one entered beta on January 31, 2025.